**The one thing that reaches other people directly**

Three conditions govern the office hours calendar event: the user's own calendar connector must create it, the user must first approve that exact event, and it includes only people the user has named. It is the sole exception to an instruction never to message anyone. Everything else meant for colleagues, such as notes and invites, stays a draft that the user edits and sends. These rules come from the instructions of the Champion Kit plugin for Claude Code.